**Q: Is there a sample project where Claude shows people what each choice looks like instead of just listing option names?**

Yes. The AskUserQuestion HTML previews demo, found at `ask-user-question-previews` in the anthropics/claude-agent-sdk-demos repository, is built for that. It's a TypeScript project on the Claude Agent SDK that uses the SDK's `AskUserQuestion` tool, the tool Claude calls to ask the user a clarifying question.

Ordinarily the person answering such a question picks from text labels. When previews are turned on, options carry a rendered HTML fragment, so the user sees a choice before committing to it. The demo applies this to branding, where the options appear as color swatches, type specimens and sample UI.